Bernard practices alone and has nobody above him to approve anything. His former colleague Amara works at a large firm where several people sign off on her work. Both wonder whether the same privacy tool can suit them.

The `cold-start-interview` skill of the privacy-legal plugin, in Anthropic's claude-for-legal GitHub repository, treats their settings differently. For a solo or small-firm practice, it tells Claude to skip the internal escalation chain. The escalation table's "escalate to" column becomes outside counsel or "no further escalation." For negotiating a DPA (data processing agreement), "escalate to GC" (general counsel) is replaced with "consult outside counsel" where applicable. Bernard is asked when he would loop in a colleague or outside counsel instead.

For a midsize or large firm such as Amara's, the skill asks about the approval chain, billing thresholds, and who signs off above the user.